A crossword-app developer has started sketching an in-house replacement for the standing instructions that her editors give Claude. Her reasoning: the company is about to bring its own encryption key to Claude Enterprise, and she expects whatever the key can't encrypt to be switched off.

She can drop the project. With customer-managed encryption keys (CMEK), where the organization's own key encrypts its Claude data, some data stays under Anthropic's key instead, and the features that store it remain available. Cowork **Global instructions** and the **Instructions for Claude** section of Personal preferences are in that group, so her editors keep them.

The single exception is the standalone Claude Design app, which is retired. If her team would rather go without a feature that stores data under Anthropic's key, some of these features, though not all, can be turned off in **Settings**.